Enterprise Admin Console management of Claude Code gives administrators of Claude Desktop third-party (3P) organizations a way to stop deploying `managed-settings.json`, the file that carries Claude Code managed settings to a developer's computer. The administrator moves most of the file's settings into the console and then removes the file from developers' computers. From then on, developers receive the settings in the terminal and in VS Code when they sign in to the organization from Claude Code. The console can't set every setting, and a developer who doesn't sign in doesn't get them.